**Startup model checks and older pins in Claude Code on Amazon Bedrock**

Startup model checks are how Claude Code on Amazon Bedrock verifies, at launch, that the account can use the models it plans to run. If you pinned an older model version and the account can invoke the newer version under the same prefix as the pin, such as `eu.`, Claude Code prompts you to update. Accepting writes the new model ID to your user settings file and restarts Claude Code. Some pins, including those in managed settings, are exempt from the check.